**How a diagnosed breakdown reaches the production report**

When a machine breakdown has been diagnosed, the stoppage has to show up in the next report's downtime log and exceptions. In the claude-for-manufacturing plugin (repository anthropics/claude-plugins-official on GitHub), that path is Chain 4, breakdown to next report. The producer is the skill `breakdown-diagnosis`, and the consumer is the skill `daily-production-report`. The file that fixes the shape of what passes between them is the downtime record contract, `downtime-record.md`, whose contract version is 3.